**Q: We're on a Claude Team plan and have a few plugins everyone should use. How do I get them to all our people, and where will they show up?**

Use a plugin marketplace. On Claude Team and Enterprise plans, an owner creates a marketplace, adds curated plugins to it, and decides exactly which plugins members can see and use. Cowork and Skills must both be enabled for the organization first.

Plugins distributed this way reach members in three places: chat (on the web and in the Chat tab of Claude Desktop), Claude Cowork, and Claude Code. For Claude Code, the member has to sign in to the session with the same Claude account.